**Troubleshooting prompt caching of tool definitions (Messages API)**

Prompt caching stores a request's prefix, the part up to a marked cache point, so later reads cost far less. These entries assume the tool list was cached in Python by marking its last tool:

```python
TOOLS[-1]["cache_control"] = {"type": "ephemeral"}
```

**Nothing is cached, and no error appears.** On Claude Sonnet 5, a cached prefix has to reach 1,024 tokens. A shorter prefix is not cached, and the API doesn't report it. Check the size of everything up to the cache point.

**The cache vanished after an edit.** Changing any tool definition loses the whole cache, not just the edited tool's share.

**Caching works for quick requests but not after a pause.** The prefix lasts five minutes by default, and every use renews it. When requests come further apart, keep it for an hour:

```python
TOOLS[-1]["cache_control"] = {"type": "ephemeral", "ttl": "1h"}
```

Writing a one-hour cache costs twice the normal input price.

**`input_tokens` dropped more than expected.** With caching on, that count leaves out the cached prefix. Add three fields to get the true input total for a request:

```python
total = (resp.usage.input_tokens
         + resp.usage.cache_read_input_tokens
         + resp.usage.cache_creation_input_tokens)
```

**Writing the cache cost more than an uncached request.** This is expected. On Claude Sonnet 5, writing the prefix is billed at 1.25 times the normal input price, and the saving comes from reads, which cost a tenth of the normal input price on that model.